# How to Put the `recruiting-pipeline` Skill to Work

The `recruiting-pipeline` skill ships with the human-resources (HR) plugin in Anthropic's anthropics/knowledge-work-plugins repository on GitHub. It instructs Claude to help track and manage hiring from sourcing through offer acceptance. The plugin is primarily designed for Cowork, Anthropic's agentic desktop application, and it also works in Claude Code.

**1. Install the plugin.**

```bash
claude plugin marketplace add anthropics/knowledge-work-plugins
claude plugin install human-resources@knowledge-work-plugins
```

**2. Bring up recruiting.** The plugin's skills are knowledge that Claude uses automatically when relevant. This skill's description names four trigger phrases: "recruiting update", "candidate pipeline", "how many candidates" and "hiring status". It also applies when you discuss sourcing, screening, interviewing or extending offers.

**3. Supply the data.** The plugin's README says it works standalone with your own input. If an applicant tracking system (ATS) is connected, the skill tells Claude to pull candidate data automatically, update statuses and track pipeline metrics in real time. Those three instructions carry the condition that the ATS is connected.

**4. Ask about the numbers.** Five metrics are listed for tracking:

- pipeline velocity
- conversion rates
- source effectiveness
- offer acceptance rate
- time to fill

A request such as "Give me a recruiting update" contains one of the trigger phrases word for word, and a follow-up question could then ask about any of these five measures.